**Q: Which task-specific tools are in the Claude for Legal artifact gallery? Names, please.**

Anthropic's changelog names six artifacts for specific legal tasks: Cite check, Jurisdiction survey matrix, Matter board, Playbook deviation board, Regulatory horizon scan, and Tabular review. Artifacts in Claude for Legal are interactive tools such as trackers and dashboards. These six are not the whole gallery. It also contains artifacts built by legal tech companies and law firms, including Harvey Intake, along with nine access-to-justice artifacts.